Owen runs Claude Code with telemetry turned off, connected directly to the Anthropic API. He works in auto mode, the permission mode in which a classifier handles permission prompts that he would otherwise answer. After an update he reads that his setup uses a different classifier by default, and he wants the old arrangement while he finishes a comparison of his workflows.

Claude Code 2.1.282, released September 24, 2026, changed auto mode to use the server-side classifier by default under two conditions together: the connection is a direct one to the Anthropic API, and telemetry is off. Owen meets both. The opt-out is the variable `CLAUDE_CODE_AUTO_MODE_SERVER` set to `0`:

```
CLAUDE_CODE_AUTO_MODE_SERVER=0 claude
```

Without that variable, his sessions use the server-side classifier.